A helper function in a theatre's box office assistant always puts the prompt cache marker on the last tool in the list. That worked until the developer hid most of the 60 tools so that Claude would look them up on demand. The last tool is now a hidden one, and the Claude API answers with a 400.

The setup uses the tool search tool, where hidden tools carry `defer_loading: true` and load only when a search finds them. A tool definition with `defer_loading: true` cannot also carry `cache_control`, the property that marks a prompt cache breakpoint. The API rejects that combination.

The fix is to change the helper so that it skips deferred tools and sets `cache_control` on a non-deferred one, such as the frequently used seat lookup tool. Such a tool is always present in a valid request, since deferring every tool is also a 400 error.